**The `fallbacks` request field**

`fallbacks` is the request field that turns on server-side fallback, a beta feature enabled with `server-side-fallback-2026-07-01`. When a safety classifier refuses a request that sets this field, the API retries the request on another model and returns one response. The field accepts `"default"` or a list of at most three entries. Rate limit and overload errors never trigger a fallback, and some refusal categories are never retried. The beta is offered on the Claude API and on Claude Models on Google Cloud (Anthropic managed).